When Claude Code is working toward a completion condition, success is only one of the ways the run can end. It also ends if the model that checks the condition after each turn decides that it can't be satisfied, or if a turn fails on an error that needs you to fix it. All three outcomes remove the goal with no action on your part. To stop earlier by your own choice, run `/goal clear`, which removes the condition that you set with `/goal`.